**Three configuration controls from Claude Code 1.0.61**

Wrapping shell commands that Claude Code runs, whether Claude or the user provided them, is the job of `CLAUDE_CODE_SHELL_PREFIX`, introduced in version 1.0.61. To stop Claude Code from connecting to an IDE automatically, that version offers `CLAUDE_CODE_AUTO_CONNECT_IDE=false`. Loading settings from a JSON file became possible in 1.0.61 too, by means of the `--settings` flag.